**Q: What name does a forked session get? Can I choose it?**

You can. `fork_session()`, the Python Agent SDK (`claude-agent-sdk`) function that copies a session's transcript into a new session, has an optional `title` parameter of type `str | None`. Whatever string you pass becomes the title of the fork:

```python
from claude_agent_sdk import fork_session

forked = fork_session(
    "550e8400-e29b-41d4-a716-446655440000",
    title="Try the OAuth approach",
)
```

Skip `title` (it defaults to `None`) and the SDK names the fork for you: it works out a title from the original session and adds `(fork)` after it.